Checking what a Claude model supports from Terraform does not involve testing whether a key exists, because every known capability always has its key. Eleven are listed: `thinking`, `effort`, `structured_outputs`, `server_tools`, `pdf_input`, `image_input`, `context_management`, `code_execution`, `citations`, `batch` and `async_tools`. The support details sit under each name. Together they form the `capabilities` object found on every item of the `anthropic_models` data source in the Anthropic Terraform provider.

```hcl
data "anthropic_models" "support" {}

output "citation_support" {
  value = { for m in data.anthropic_models.support.items : m.id => m.capabilities.citations.supported }
}
```